A Claude Code hook that has to judge a shell command about to run during skill loading can read the exact command text from `tool_input.command` and learn from `tool_name` whether `Bash` or `PowerShell` will run it. The loading skill or command is described by `command_name`, `command_source`, and `invoked_by`, and `permission_mode` arrives with the common input fields. Looking up `tool_use_id` in the transcript finds nothing, since that ID belongs to the command and names no tool call. These fields make up the input of `PreSkillShellCommand`, an event requiring v2.1.332 or later.